**Comparison: manual media queries and framework utilities**

Two common ways of making a web layout adapt to screen width appear in Anthropic's article "Build responsive web layouts" (October 10, 2025). One is to write CSS media queries by hand. The other is to use the responsive class systems of CSS frameworks such as Bootstrap and Tailwind, which abstract the media query logic away. Both rely on breakpoints, the viewport widths at which styles change.

**How styles are applied.** By hand, the developer writes base styles and adds rules such as `@media (min-width: 768px) { ... }`, typically at 768px for tablets, 1024px for desktop and maybe 1440px for large screens. With a framework, classes like `col-md-6` or `lg:flex-row` apply styles automatically at predefined breakpoints:

```html
<div class="grid grid-cols-1 lg:grid-cols-3 gap-4">
  <div class="card">...</div>
  <div class="card">...</div>
  <div class="card">...</div>
</div>
```

**What each gives.** Manual queries offer precise control at specific widths. Framework utilities speed up development through consistent breakpoint conventions and pre-tested responsive patterns.

**What each costs.** Manual work leaves duplicate or overridden styles that get hard to follow in large stylesheets. A framework ties the project to its own breakpoint system, which may not match the design: its tablet breakpoint might trigger at 768px when the content needs adjusting at 850px. Customizing those breakpoints usually takes a project-wide configuration change that affects every responsive utility in the codebase.

**Debugging.** Because frameworks hide the underlying CSS, layout faults can be harder to diagnose. Working out why a Tailwind layout fails at a given width means translating the utility classes back into CSS properties and understanding how those properties interact.